Mei administers Claude for a university lab whose access runs through Google Cloud in the Anthropic-managed arrangement. While drafting a request to set up a new space for a visiting research group, she can't see where her cloud project should be named. She looks for a body field or a header for it, and she is also unsure what to write for the location.

With the Claude API's Create Workspace endpoint (beta API reference), both values sit in the URL path. The Google Cloud example inserts the project after `/v1/projects/` by way of the environment variable `ANTHROPIC_GOOGLE_CLOUD_PROJECT`, and its location segment reads `locations/global`.

```bash
export ANTHROPIC_GOOGLE_CLOUD_PROJECT="my-lab-project"
URL="https://claude.googleapis.com/v1/projects/$ANTHROPIC_GOOGLE_CLOUD_PROJECT/locations/global/claudeOrganization/invoke/v1/organizations/workspaces"
```

Mei exports the variable with her own project before running `curl`, and the shell fills it into the address.